The help desk at a retailer gets a wave of tickets: developers who sign in with an Anthropic account can't start Claude Code or finish logging in. Their screens name a setting and tell them to contact their administrator. Dmitri recalls that his deployment template left the list of permitted organizations blank.

The setting is `forceLoginOrgUUID`, which in a managed source restricts claude.ai logins to listed organizations. If a managed source sets it to an empty array, or to anything other than a string or an array of strings, those users are blocked in exactly this way. Dmitri fixes `managed-settings.json` by supplying a UUID:

```json
{
  "forceLoginOrgUUID": "xxxxxxxx-xxxx-xxxx-xxxx-xxxxxxxxxxxx"
}
```

One case differs. A `policyHelper` that emits a value of the wrong type for this key fails its run instead.